**`/workspace` lifetime at a glance (self-hosted Claude Managed Agents on Kubernetes)**

`/workspace` sits on a volume that belongs to one session and is 10 GiB under the chart's defaults. The dispatcher, which gives each session its sandbox pod, handles deletion:

| Event | What happens to the volume |
| --- | --- |
| The session's pod goes away | It stays, so the next message finds its files |
| An error ends the session | Usually deleted within about 5 minutes |
| The session is archived after its turn ends | Usually deleted within about 5 minutes |
| The session is deleted | Usually freed within 20 minutes |